Where an agent's tokens go determines the remedy for context bloat on Claude Platform. If they go to tool definitions loaded at the start, the match is tool search. If they go to back-and-forth `tool_result` roundtrips, in which tool output is returned to Claude call by call, look at programmatic tool calling. When the trouble is paying again and again for the same definitions, prompt caching applies. When outdated `tool_result` blocks fill the conversation history, context editing is the one to use.